**I tuned effort on Claude Fable 5.1. The same steps should pay off equally on Fable 5.2, no?**

**Answer:** The measurements don't support carrying the tuning over. Anthropic compared effort levels on November 3, 2026, on the 44 fully graded tasks of its DeepResearch Bench II subset (a research-agent benchmark), with Claude Fable 5.2 tested before release. Gains in points, with 95% intervals:

| Effort change | Claude Fable 5.1 | Claude Fable 5.2 |
| --- | --- | --- |
| `low` to `medium` | 1.9 (0.6 to 3.1) | 0.6 (-0.6 to 1.8) |
| `low` to `high` | 2.3 (1.3 to 3.3) | 3.3 (1.7 to 4.9) |

Fable 5.1 collected most of its gain at `medium`. On Fable 5.2 the `medium` interval includes zero, while the gain at `high` has an interval wholly above zero.